**Q: What should I save before restoring a backup on self-hosted Claude Managed Agents? My agents produced reports this morning and I'd hate to lose them.**

A: Two kinds of files are at risk. Sessions created since the backup lose their `/workspace` files unless you copy them. Files API outputs written after the backup are lost, so if this morning's reports were written that way, download the ones you need while the new release is still running.

Plan for one more effect that isn't about files. Any unfinished turns run again after the restore, which means their tool calls can repeat.